**Q: Management wants a go/no-go list before we touch the MCP tunnel we set up in claude.ai during the research preview. What belongs on it?**

Put four items on it, and clear them before you follow any migration path in Claude Enterprise:

1. **Access:** Confirm that your organization has access to MCP tunnels. The tunnel's page shows a **Beta** badge or a **Beta token** if it does.
2. **Tunnels API key:** If you installed with one, have an Owner revoke it before you start.
3. **IP allowlist:** An install that uses a connect token needs an entry.
4. **Beta token:** Check whether the tunnel has one. On release 3.0.0 or later, don't rotate it for an upgrade.

The research preview tunnel keeps working while you go through these checks.